To thin out a long list of Claude API setups for a chemistry-tutoring bot, a developer grabs the first few easy questions in the test set and times everything on them. A measured latency search also screens on part of the eval, the project's scored tasks, but it chooses that part carefully. The quick first pass runs each configuration (a combination of model, effort level and thinking setting) on a subset written into the decision rules before any comparison. The subset is stratified. It is large enough for the latency percentile that the team chose to measure. It also keeps the hardest tasks, which for this bot means the multi-step reaction problems stay in rather than being left for later.